# Code review: a Python client for `GET /v1/compliance/organizations`

The submitted Python helpers process parsed JSON from the Compliance API's List organizations endpoint.

```python
import base64

LABELS = {
    "claude_enterprise": "Enterprise",
    "claude_team": "Team",
    "claude_platform": "Console",
}

def label(org):
    return LABELS[org["organization_type"]]

def next_params(body):
    return {"page": base64.b64decode(body["next_page"]).decode()}
```

**The mapping is correct.** `claude_enterprise` denotes a claude.ai organization on the Enterprise plan, `claude_team` a claude.ai organization on the Team plan, and `claude_platform` a Claude Console organization.

**The lookup is too strict.** `organization_type` is optional, and it is null for any organization that is none of those three kinds. More values can also be added later. As written, `label` raises a `KeyError` on a missing field, on null and on a new value. A client should handle a value it doesn't recognize exactly as it handles null, so all these cases need one fallback.

**The token must not be decoded.** The `next_page` value is an opaque string, meaning that clients are not supposed to parse or interpret it. Its format may change without notice, so logic built on its present appearance can break. Pagination works by taking `next_page` from one response and sending it, untouched, as the `page` query parameter on the following request.

Suggested revision:

```python
def label(org):
    return LABELS.get(org.get("organization_type"), "Other")

def next_params(body):
    if not body["has_more"]:
        return None
    return {"page": body["next_page"]}
```

The revised `next_params` checks `has_more`, the boolean that says whether further records exist, before it reads a token. A `limit` parameter can be added to the returned dictionary to set the page size.